`next_page` is the end-of-transcript signal on `GET /v1/compliance/apps/sessions/local/{session_id}/messages`. This Claude Compliance API endpoint gives Claude Enterprise organizations the transcript of a session that ran on a user's machine. While `next_page` holds a cursor, send it back as the `page` parameter to get further messages, and stop only when it is `null`. The message count tells you nothing about completion. `limit` defaults to 100 and can go up to 1,000, but the endpoint can close a page early once the response hits its size limit.